**`AgentToolUse`, `AgentMcpToolUse` and `AgentCustomToolUse` compared (Rust SDK)**

These three variants of `BetaManagedAgentsStreamSessionEvents` report tool calls in Claude Managed Agents (beta), and they ask different things of a Rust client.

- `AgentToolUse`: answer it only when it pauses, meaning `evaluated_permission` is `Ask`.
- `AgentMcpToolUse`: a call to a tool on an MCP server, answered under the same condition.
- `AgentCustomToolUse`: a tool that the client itself executes once the call is permitted, sending the output back with `user_custom_tool_result`.

An `AgentToolUse` or `AgentMcpToolUse` event that did not pause needs no reply.